For social media automation through a command-line interface, the Claude marketplace carries a plugin by Parag Hasmukhbhai Gajera. The plugin is a skill built for one particular tool, the iHatePosting CLI, and it goes by that tool's name: iHatePosting. Gajera is the person credited as its maker on the marketplace listing.